# Which request lists skills on your platform?

The Claude API's List Skills call is a GET on `/v1/skills`, but the host and the credentials depend on where you run it. Find your platform below.

**If you call the Claude API directly,** use `api.anthropic.com` with your API key as a bearer token.

```bash
curl https://api.anthropic.com/v1/skills \
    -H 'anthropic-version: 2026-10-21' \
    -H "Authorization: Bearer $ANTHROPIC_API_KEY"
```

**If you use Claude Platform on AWS,** sign the request with SigV4 (AWS request signing) and send the workspace ID as a header.

```bash
curl https://aws-external-anthropic.$AWS_REGION.api.aws/v1/skills \
    -H 'anthropic-version: 2026-10-21' \
    --aws-sigv4 "aws:amz:$AWS_REGION:aws-external-anthropic" \
    --user "$AWS_ACCESS_KEY_ID:$AWS_SECRET_ACCESS_KEY" \
    -H "x-amz-security-token: $AWS_SESSION_TOKEN" \
    -H "anthropic-workspace-id: $ANTHROPIC_AWS_WORKSPACE_ID"
```

**If you use Google Cloud (Anthropic managed),** place the project and workspace ID in the URL path and pass a gcloud access token.

```bash
curl https://claude.googleapis.com/v1/projects/$ANTHROPIC_GOOGLE_CLOUD_PROJECT/locations/global/workspaces/$ANTHROPIC_GOOGLE_CLOUD_WORKSPACE_ID/invoke/v1/skills \
    -H 'anthropic-version: 2026-10-21' \
    -H "Authorization: Bearer $(gcloud auth application-default print-access-token)"
```

**If you use Microsoft Foundry,** address your resource's host and authenticate with the `api-key` header.

```bash
curl https://$ANTHROPIC_FOUNDRY_RESOURCE.services.ai.azure.com/anthropic/v1/skills \
    -H 'anthropic-version: 2026-10-21' \
    -H "api-key: $ANTHROPIC_FOUNDRY_API_KEY"
```

List Skills accepts two optional string headers, `anthropic-version` and `anthropic-workspace-id`. All four requests above send `anthropic-version: 2026-10-21`. Only the AWS request includes `anthropic-workspace-id`. The Google Cloud request names its workspace in the path, and the Claude API and Microsoft Foundry requests shown here name no workspace. Bearer tokens appear twice, but they differ: one is an Anthropic API key, and the other is produced by `gcloud auth application-default print-access-token`.